A drone survey firm has just created a second Slack workspace for field pilots. Its developer hopes that one Terraform block will link the workspace to Claude and set workspace-wide instructions.

Terraform handles only the second part. No resource connects a workspace, which can be done in claude.ai. After that, `anthropic_beta_claude_tag_slack_workspace` manages the workspace's Claude Tag settings. Its `id` takes the Claude Tag ID that begins with `slws_`:

```hcl
resource "anthropic_beta_claude_tag_slack_workspace" "pilots" {
  id = var.claude_tag_workspace_id # slws_ ID
  settings = {
    enabled      = true
    instructions = var.instructions
  }
}
```

The first apply clears any of `enabled`, `instructions`, `model`, `environment_id` and `guest_policy` that is left out. The similarly named `anthropic_workspace` resource is unrelated: it manages a Claude Platform workspace. The Claude Tag API is a beta for Claude Enterprise organizations only.